**Why your own Console key can fail inside a session**

Claude Code cloud sessions run in your claude.ai organization, which makes an API key from your Claude Console another organization's credential, even though the key is yours. That distinction matters starting the week of December 14, 2026. From then on, in Anthropic-hosted sessions with network access set to **Limited** or **None**, some of the Claude API requests that your code sends with such a credential fail. These failing requests are known as blocked calls.